`.claude/launch.json` holds the preview server configuration for the Code tab in Claude Desktop. Claude detects your dev server setup automatically and stores the result in this file, at the root of the folder you selected when starting the session. Preview treats that folder as its working directory. If you selected a parent folder, dev servers in its subfolders aren't detected automatically. To use one, start a session in that subfolder directly or add a configuration manually.